**`SystemMessage` with subtype `"init"`**

A `SystemMessage` with subtype `"init"` is the message that the Claude Agent SDK (Python and TypeScript) yields at the start of a session, and it contains session metadata. It belongs to the first step of the agent loop, in which Claude receives the prompt together with the system prompt, the tool definitions and the conversation history. When a `SessionStart` or `Setup` hook runs during session startup, that hook's lifecycle messages arrive before the `init` message.